**Q: Does alts-brief ever hold back one of its five platform reads? And what if I want it to check an alts platform that isn't on the list?**

In the Claude for Financial Advisors plugin, alts-brief sends its five `source-extract` subagent reads (iCapital, Addepar, CAIS, Orion Connect, Envestnet) every time, with one exception. When the tool search finds tools for more than one liquid-book platform, their Step 2 (liquid book) reads wait on a book-of-record question to the advisor. Every other read still goes out in the first message.

An additional alts platform that you ask for gets its own `source-extract` dispatch in that same message, using Step 1's schema for the alts book. It is also named in the brief's Sources line.